**`fiscal_year_start_month` (Zoho Books connector)**

`fiscal_year_start_month` is a field returned by the Zoho Books connector's `get_organization` call. The month-end-prep skill in Anthropic's small-business plugin describes it as a zero-based month index, so `0` means January rather than `1`. The financial year ends on the last day of the month before the indexed month. A value of `0` therefore gives a year that starts in January and ends on 31 December.